**Postmortem: memory store calls returned 400 after a TypeScript SDK upgrade**

*Background.* Our export service reads Claude Managed Agents memory stores with the TypeScript SDK, paging through `GET /v1/memory_stores/{memory_store_id}/memories` and saving its page cursor between runs. In early July 2026 we upgraded to TypeScript SDK 0.110.0.

*What changed upstream.* According to the July 2, 2026 release, that version sent the `agent-memory-2026-07-22` beta header on all memory store calls in place of `managed-agents-2026-04-01`. Python 0.116.0, Go 1.56.0, Java 2.48.0, Ruby 1.55.0, PHP 0.36.0, C# 12.35.0 and CLI 1.16.0 did the same.

*Fault 1: both headers.* Our code passed `betas` explicitly, and the upgrade commit appended the new value:

```typescript
// wrong: both values on a memory store call return 400
betas: ["managed-agents-2026-04-01", "agent-memory-2026-07-22"]

// fixed: replace the old value
betas: ["agent-memory-2026-07-22"]
```

On memory store endpoints the new header replaced the old one, so the two could not travel together.

*Fault 2: a saved cursor.* The stored cursor had been issued without the new header, which made it invalid with the header. We deleted it and restarted from the first page.

*Fault 3: row order.* The export passed `order_by` and `order`. The new header ignored both and returned memories in a stable, server-defined order. We removed the parameters and now sort rows in the service after collecting every page.

*Why we did not roll back.* Returning to the old header offered only a short delay, because `managed-agents-2026-04-01` was scheduled to adopt the same list behavior on July 22, 2026.